A student adapting the email agent demo from the anthropics/claude-agent-sdk-demos repository has hard-coded, in her browser code, a list of the data types and panels that the backend offers. The list goes stale whenever a teammate adds one.

The demo's UI State and Components System sends that information when a client connects over WebSocket. The server delivers the initial templates in two messages:

```typescript
{
  type: 'ui_state_templates',
  templates: UIStateTemplate[]
}

{
  type: 'component_templates',
  templates: ComponentTemplate[]
}
```

A UI state template defines a data structure with its ID, name, description and initial state, and these arrive in `ui_state_templates`. The component templates arrive in `component_templates`. Since both messages name their array `templates`, her code should check `type` to tell them apart, and the hard-coded list can go.